**I'm new to the month-end-closer plugin in anthropics/financial-services and I'd like to try its variance-commentary skill on our close. What numbers do I have to give it before it can write anything?**

Three sets of figures are needed: current-period actuals, prior-period actuals and budget. All three have to cover the same scope. From those inputs the variance-commentary skill has Claude produce a commentary table, in which each flagged P&L or balance-sheet line appears with its three values, its variance against the prior period, its variance against budget, and a one-sentence explanation of the movement. The prior-period actuals feed the first comparison and the budget feeds the second. If your firm has its own materiality threshold, provide that as well, because the skill tells Claude to use the provided value.